**dataroom-watcher (Corporate Legal plugin)**

dataroom-watcher is included in Corporate Legal, a plugin in the Claude marketplace. The plugin's listing says that it monitors the virtual data room (VDR) for new document uploads and posts closing checklist status on a schedule. It also flags new uploads that match high-priority categories. Trigger phrases for dataroom-watcher include "what's new in the data room" and "VDR updates".